# Crash reports stopped although `disableEssentialTelemetry` is `false`

A device running Claude Desktop on third-party (3P), version 2.7032.0 or later, can stop sending crash reports even though `disableEssentialTelemetry`, the key for essential telemetry, is `false`. In that state the other two parts of the category, error stack traces and performance timings, continue to be sent. The cause is an Enterprise Admin Console switch named **Keep only your organization ID and restrictions on disk**, which ends crash reports regardless of that `false` value.